An agent in Claude Managed Agents (beta) that must work with Word, Excel, PowerPoint, or PDF files can attach skills that are already present in every workspace, with no upload step. These are the pre-built Anthropic skills, named `docx`, `xlsx`, `pptx`, and `pdf` respectively. Expertise that you write yourself and upload to your workspace belongs to the second type of attached skill, the custom skill.